**Decision guide: which Claude Code parallelism tool, and which way into a worktree?**

Claude Code offers several ways to run work in parallel. Start from the problem you have.

| Your need | What fits |
|---|---|
| Sessions must not touch each other's file edits | Worktrees, which are separate git working directories, each on its own branch |
| One session's job should be split into parts | Subagents |
| A session in one worktree found something another should know | Cross-session messaging |
| Work split inside a session, with isolated edits as well | Subagents and worktrees together |

Once you have settled on worktrees, choose how to get into one.

**You know before launch that you want isolation.** Use the flag, `--worktree` or `-w`, with a name. By default, `claude -w fix-login` creates `.claude/worktrees/fix-login/` at the repository root on a new branch, `worktree-fix-login`, and starts Claude there.

**You realize it partway through a session.** Tell Claude to "work in a worktree", and it makes one using its `EnterWorktree` tool. From inside a worktree, Claude can call that tool again with a target path to move to a different worktree under `.claude/worktrees/`. Nothing happens to the one it left.

**The setting `permissions.blockWritesOutsideWorkingDirectories` is on.** The mid-session route is closed, since Claude Code removes `EnterWorktree` and `ExitWorktree` or refuses calls to them. For an interactive session, begin with `claude --worktree` instead.

**Your project uses a version control system other than git.** Configure hooks that take the place of Claude Code's git logic.